**Q: Can a company run Claude inside its own data center, or is it cloud only?**

A: It can. Anthropic announced that Claude via AWS AI Factories is now available, and the offering lets enterprises run Claude in their own data center. The deployment is a dedicated one, and AWS builds and operates it. In practice, the hardware that serves Claude's family of models sits on the enterprise's premises, while the work of constructing and running that infrastructure falls to AWS. Anthropic describes it as a way to access Claude on premises, on infrastructure built and operated by AWS. Availability has a condition: Claude via AWS AI Factories is offered in approved geographies.